Call Tool Request and Call Tool Result

"Call Tool Request" is the Model Context Protocol (MCP) message that a client sends when Claude needs to call a tool provided by an MCP server. On receiving it, the server processes the request and runs the tool. It then replies with a "Call Tool Result" message, which contains the tool's output. Both are JSON messages, and together they form one of MCP's request-result pairs.